**Keeping an Enterprise Admin API key out of other Terraform provider blocks**

An Enterprise Admin API key exported as `ANTHROPIC_API_KEY` can be picked up by other Anthropic provider blocks in the same Terraform configuration. Setting `profile` in each of those blocks prevents this, because an argument in the block outranks the environment variable. The situation arises when managing Claude Tag in Slack for a Claude Enterprise organization, which requires that key and a dedicated configuration or provider block pinned to the Enterprise organization. The beta resources involved are named `anthropic_beta_claude_tag_*`.